Sam likes leaving a friendly paragraph at the bottom of every config file in his board-game-café reservation project, assuming that it is only a comment. In Markdown resource files for `ant apply` (CLI 1.30.0 or later), that paragraph is sent to the Claude API.

The frontmatter is the request body, and the prose beneath it fills the resource kind's text field:

| Kind | Where the prose goes |
|---|---|
| Agent | `system` |
| Environment | `description` |
| Memory store | `description` |
| Deployment | The message that starts each session |
| Vault | No text field exists |

A note under an agent's frontmatter therefore becomes part of its system prompt. A vault (CLI 1.34.0 or later) takes only `display_name` and, optionally, `metadata`, and `ant apply` refuses a vault Markdown file that has prose. Sam deletes the paragraph from his vault file.